Stubs stand in for a Claude app's tools during an eval under two conditions. The first is that the tools cause real-world side effects, such as sending emails, writing to databases or deleting files. The second is that they depend on live external state that has since changed. A stub may replay canned tool results, though this is optional. With stubs in place, the grader assesses the model's tool calls and its response text, not the downstream effect.